**Worked example: a quote request with no burden rate on file**

Suppose an estimator using the Claude for Manufacturing plugin types "Price 250 of PN-4402-A". The quote-build skill starts its cost buildup and finds that the burden rate, which covers a machine's cost of ownership, is absent everywhere: no `MFG_*` variable is set, and the plant profile has neither a confirmed value nor a placeholder.

*What Claude produces.* The skill directs it to carry the buildup up to the point where the burden rate is required, then name that rate as missing and list the lines it blocks. It does not supply a realistic-looking figure of its own, because an error of that kind stays hidden until the job runs.

*What stays off the page.* There is no total for the 250 pieces and no unit price. Standard cost multiplied by 250 is excluded, and so is last year's sell price multiplied by 250. The skill regards both as prices arrived at by a side door, which end up being quoted once they are written down.

*How earlier orders appear.* Any prior sales are listed as history, each order on its own line. None of them is extended by the requested 250, and none sits under the heading "unit price."

*If the estimator presses.* A request for "just a ballpark" is declined on the same grounds.

*After the rate is on file.* The burden rate is multiplied by the hours and shown on the internal cost-basis sheet, which gives the estimator a basis to defend. It is kept off the customer-facing quote entirely. Claude does not repeat the value back in conversation unprompted, and confirms it by name alone if it comes up, since the skill treats sensitivity as a question of storage and audience, not of hiding the rate from the skill.